Claude Academy, found at academy.claude.com, is a learning site with material from Anthropic's education team. It offers three kinds of content: courses, tutorials, and use cases, and all of them are free. Its stated aim is to teach people to use AI safely, effectively, and with intention. The site includes learning material on Anthropic products such as Claude and Claude Code, along with AI Fluency courses on mindsets and mental models for working with AI.